A researcher who writes small analysis scripts starts a new repository almost every week. Each time, he copies the same shell restrictions for Claude into the new folder, and twice he has forgotten to do it.

Copying is unnecessary in Claude Code. Bash sandboxing, the feature in which the operating system limits where Claude's shell commands can write and which network hosts they can reach, can be configured once in the settings file in his home folder:

```
~/.claude/settings.json
```

Sandbox settings placed there apply across projects, so each new repository picks them up without extra setup. The project-level alternative, `.claude/settings.local.json`, applies to a single project and suits settings that only one repository needs. For restrictions he wants in every repository, the home-folder file is the one to edit.